**`next_step(call)` in the Managed Agents reference loop (Python)**

`next_step(call)` chooses the action for one tool call in a Claude Managed Agents session (beta namespace; Python 3.11+, `anthropic` 2.19.0+). It reads the state recorded from events and falls back to the call's `evaluated_permission`. `ask` yields `confirm`, the user prompt, for any tool type. `allow` yields `run` for `agent.custom_tool_use` calls only. Denied or closed calls need nothing, and a custom call with any other value raises `RuntimeError`.

```python
def next_step(call):
    state = states.get(call.id, call.evaluated_permission)
    if state == "ask":
        return confirm
    if call.type != "agent.custom_tool_use" or state in ("deny", "closed"):
        return None
    if state == "allow":
        return run
    raise RuntimeError(f"Not running {call.id}: its permission is {state}")
```